**Marketplace `name` (Claude Desktop on 3P)**

The `name` field in `marketplace.json` names a plugin marketplace, as in `"name": "acme-internal"`. Claude Desktop on 3P allows up to 128 characters, drawn from ASCII letters, digits, periods, underscores, and hyphens. The first character has to be a letter or a digit, and the last character can't be a period. Three values are reserved: `unknown`, `org`, and `org-provisioned`.